**What's that `loop:` in front of `for await` in Managed Agents TypeScript examples? Never seen that syntax.**

It's a statement label, and it lets code inside the `switch` leave the surrounding loop. A plain `break` within `switch (event.type)` exits only the switch, so the `for await` would move on to the next event. Writing `break loop` ends the labeled loop, which is what you want when a Claude Managed Agents session reports a terminal status:

```typescript
const stream = await client.beta.sessions.events.stream(session.id);

loop: for await (const event of stream) {
  switch (event.type) {
    case "session.status_idle":
      if (event.stop_reason.type !== "requires_action") break loop;
      break;
    case "session.status_terminated":
      break loop;
  }
}
```

The idle case uses both forms: on `requires_action` the session is waiting on you, so the plain `break` keeps the stream going.